`client.beta.agents.create` takes the same fields in Python (SDK 1.13.0 or later) and TypeScript when creating a Claude Managed Agents (beta) agent with dynamic workflows, programs that run many agents in the background. The `multiagent` field carries the setting, and `system` should say when to start a run. Amazon Bedrock does not accept this type.

```python
agent = client.beta.agents.create(
    name="Contract Reviewer", model="claude-opus-5-6",
    system=..., tools=[...],
    multiagent={"type": "multiagent_20261001", "workflows": {"type": "enabled"}},
)
```

```typescript
const agent = await client.beta.agents.create({
  name, model, system, tools,
  multiagent: { type: "multiagent_20261001", workflows: { type: "enabled" } },
});
```